**Q: In the MCP Tasks extension, which type describes the full task state I get from polling, and which fields come with each status?**

That type is `DetailedTask`. SEP-2663, the MCP Tasks Extension proposal (created 2026-04-27, Final), defines it in TypeScript as a union used by `tasks/get` responses and `notifications/tasks` notifications to give complete task state:

```ts
export type DetailedTask =
  WorkingTask | InputRequiredTask | CompletedTask | FailedTask | CancelledTask;
```

Each member extends the base `Task` shape and fixes `status` to one value. Three members inline a payload: `InputRequiredTask` adds `inputRequests`, `CompletedTask` adds `result`, and `FailedTask` adds `error`. `WorkingTask` and `CancelledTask` add no payload field. Checking `status` therefore tells a client which extra field to read. The proposal is preserved as accepted, and the current MCP specification covers later revisions.